What exactly does a developer type so that an agent knows where a remote tool server lives? The question comes up at a car-rental firm whose fleet lookups run on an MCP server, with only a web address to go on.

In Claude Managed Agents (the `client.beta` namespace of the Python SDK), `client.beta.agents.create` takes two linked entries. Each item in `mcp_servers` is a dict of three keys: `"type"` set to `"url"`, a `"name"` for the server, and its `"url"`. The `tools` list then gets an `mcp_toolset` entry whose `"mcp_server_name"` repeats that name, which is how it points to the server.

```python
agent = client.beta.agents.create(
    name="Fleet Agent",
    model="claude-opus-5-6",
    mcp_servers=[
        {"type": "url", "name": "my-tools", "url": "https://my-mcp-server.example.com/sse"},
    ],
    tools=[
        {"type": "mcp_toolset", "mcp_server_name": "my-tools"},
    ],
)
```

No auth belongs in either dict. Credentials for that URL go in a vault, which the session attaches with `vault_ids`.